Most charts that Kwame has installed at his university's computing group were run against a namespace someone else had prepared. This time the cluster is empty, and he wonders whether Helm will set one up for the pods that run Claude agent sessions.

For Claude Managed Agents self-hosted sandboxes on Kubernetes, the `cma-sandboxes` chart does not create its namespace. Kwame creates it before installing and adds two labels:

```sh
kubectl create namespace cma
kubectl label namespace cma pod-security.kubernetes.io/enforce=restricted pod-security.kubernetes.io/enforce-version=latest
```

Those labels hold every pod in the namespace to the restricted Pod Security Standard. One release of the chart holds the sandboxes of one environment in a namespace of its own, so `cma` is reserved for this release. The environment Secret, the dispatcher's TLS Secret and the CA ConfigMap are then created in the same namespace, ahead of `helm install`.